**Q: How much time did IDC save on planning with Cowork?**

Planning sprints went from three weeks to three days, according to Anthropic's October 28, 2026 article on IDC's use of Claude. IDC's product teams gave Cowork their research and internal files, and Cowork wrote the first draft of the plan. The article reported one more time saving under the same heading of planning and strategy: writing a new test to check that code works took IDC about 20 minutes, down from days. Both figures describe IDC's internal work as of the date of the article.